**Enforcing rules and test results in Claude Code**

Some rules in a Claude Code setup must never be skipped, and some turns should depend on what the tests really reported. One feature handles both needs, and it is hooks. A developer enforces the non-negotiable rules with them and also uses them to gate a turn on real test results, as taught in Claude Academy's Claude Code in Action.